**Q: What does adding a plugin folder have to do with the sandbox? My TypeScript Agent SDK `reloadPlugins()` call rejected with `the sandbox could not be rebuilt to keep shell commands out of this folder`.**

When sandboxing is on and you add folders through `addPlugins`, Claude Code rebuilds the sandbox configuration. The rebuild makes sure that shell commands running in the sandbox have no write access to the folders you're adding. If that rebuild fails, the call rejects with the message you saw.

Check that your sandbox settings still make up a valid configuration. The session keeps its existing plugins after this failure, but none of the new folders were added, so include them in `addPlugins` again on the retry. `addPlugins` works with Agent SDK v0.3.301 or later and Claude Code v2.1.301 or later.